**Are MCP icons just a tools thing, or can other objects have them too?**

Four kinds of object can carry icons in the Model Context Protocol specification (2026-07-28). On an `Implementation`, the icon visually identifies the MCP server or client itself. On a `Tool`, it represents what the tool does. A `Prompt` icon is displayed alongside prompt templates, and a `Resource` icon signals the type of resource. All four use the same `icons` property, an array of `Icon` objects with a required `src` URI. A weather server, for instance, could have one icon for itself and a different one for its `get_weather` tool.